**Two compile errors on one system prompt**

*Claude API, C#. First I tried `SystemTextBlockParam`: type not found. Changed it to `TextBlockParam` in an array: can't convert. What am I missing?*

You hit both known traps for block-form system prompts, one after the other. The Claude C# SDK has no `SystemTextBlockParam` at all, so moving to the regular `TextBlockParam` was the right fix for the first error. The second error comes from the container. `System` takes the union `MessageCreateParamsSystem`, and its implicit conversion needs the concrete `List<TextBlockParam>` type. Array literals do not convert.

This version avoids both problems:

```csharp
System = new List<TextBlockParam> {
    new() { Text = "You are a support assistant." },
},
```

If you have no need for blocks, the same union also accepts a plain `string`.